One failure in the AWS CLI request for zero data retention (ZDR) on Amazon Bedrock is harmless, and another needs Anthropic's help. If outbound identity federation was enabled earlier, `aws iam enable-outbound-web-identity-federation` answers with a `FeatureEnabled` error, and nothing remains to turn on. If AWS isn't offering the ZDR program to your account, give the Anthropic account team its AWS account ID. You recognize that second case by a `ResourceNotFoundException` from this command:

```bash
aws bedrock start-trusted-access-program-account-application \
  --program-identifier anthropic-zdr-platform \
  --region us-east-1
```